Claude Opus, Anthropic's suggested first choice for most agent workloads, should be tried in its newest version at default effort and then measured on your own workload. Effort is the per-request setting that trades cost for intelligence. Claude Fable 5.2, the frontier model, is the step up. Choose it for demanding reasoning and long-horizon agentic work, or when evals on the newest Opus still fall short at higher effort. Fable 5.2 has data retention requirements, so check them before you try the model.